**Our team is half Windows, half Mac. I assumed the Windows people could run `claude-security` through WSL 2 and the Mac people could run it natively. Is that right?**

Neither route works. The Claude Security plugin's `claude-security` shell command isn't supported on macOS or WSL 2, so those users scan in a Claude Code session.

On Windows itself the command does run, but it stops unless you add `--no-sandbox`, since the sandbox is Linux-only. That flag takes the place of `--provider` and `--model-base-url`. To scan the current branch's changes:

```bash
claude-security --no-sandbox --changes
```

Tell your Windows colleagues what this means: with `--no-sandbox`, the scan runs in auto mode with their own user's access.